**Q: I'm moving an old v0.x workflow to v1.0 of Claude Code Action. What do I do with `direct_prompt` and `custom_instructions`?**

Both inputs are deprecated in v1.0 of Claude Code Action (`anthropics/claude-code-action`), and each has a replacement. Use `prompt` where you had `direct_prompt`. For `custom_instructions`, use the `claude_args` input with the `--append-system-prompt` flag, which adds your text to the default system prompt as v0 did. A migration looks like this:

```yaml
# Old (v0.x)
direct_prompt: "Review this PR"
custom_instructions: "Focus on security"

# New (v1.0)
prompt: "Review this PR"
claude_args: |
  --append-system-prompt "Focus on security"
```